**Q: Which plain text-output slash commands can I type from my phone or browser when driving Claude Code over Remote Control?**

Eight text-output commands work from both mobile and web when Remote Control connects you to a Claude Code session on your machine:

- `/compact`
- `/clear`
- `/context`
- `/usage`
- `/exit`
- `/usage-credits`
- `/recap`
- `/reload-plugins`

Two carry an extra condition: `/exit` and `/reload-plugins` work only when the session runs in an interactive terminal. Also note that for a Team or Enterprise member without billing access, `/usage-credits` from mobile or web doesn't send a request to the admin and tells the member to run the command in the interactive CLI.